**Synonym mixing in Agent Skill instructions**

A Skill that says "pull" in one step, "retrieve" in another and "get" in a third uses several words for one action, where "extract" alone would do. Likewise, "box," "element" and "control" should collapse into "field," while "URL," "path" and "API route" should all become "API endpoint." Instructions in Agent Skills on Claude Platform are easier for Claude to parse and follow when each concept keeps a single name. The guideline is known as using consistent terminology.